# How to download a chat file's content with the Claude Compliance API

The Claude Compliance API returns the binary content of a file that was referenced in chat messages through its "Download file content" endpoint:

**GET** `/v1/compliance/apps/chats/files/{claude_file_id}/content`

**Step 1: Have the file ID ready.** The endpoint has a single path parameter, `claude_file_id`. It is a string that holds the file's tagged ID, which looks like `claude_file_abc123`. Store it in a shell variable named `CLAUDE_FILE_ID`.

**Step 2: Have a Compliance API key ready.** The request below reads the key from `ANTHROPIC_COMPLIANCE_API_KEY` and presents it as a bearer token in the `Authorization` header.

**Step 3: Choose the headers.** Two headers are listed for this endpoint. The first is `anthropic-version`, a string, which the request below sets to `2026-10-21`. The second is `x-api-key`, an optional string, which the request below leaves out.

**Step 4: Send the request.**

```bash
curl https://api.anthropic.com/v1/compliance/apps/chats/files/$CLAUDE_FILE_ID/content \
    -H 'anthropic-version: 2026-10-21' \
    -H "Authorization: Bearer $ANTHROPIC_COMPLIANCE_API_KEY"
```

With `CLAUDE_FILE_ID` set to `claude_file_abc123`, the shell expands the URL to `https://api.anthropic.com/v1/compliance/apps/chats/files/claude_file_abc123/content`. The `Authorization` header is wrapped in double quotes so that the shell substitutes the key, while the `anthropic-version` header contains no variable and can stay in single quotes.

**Step 5: Treat the result as binary.** What comes back is the file's binary content, so handle it as bytes to be saved to a file.